Raj, a data engineer, told Claude Code in his settings never to read `.env` and never to fetch from one particular domain. Later he notices that a script Claude ran loaded `.env` anyway, and that `curl` reached the domain.

Neither is a malfunction. Claude Code permission rules match tool calls, not intent, and that gives them edges:

- A `Read` deny rule such as `Read(./.env)` also applies to some Bash commands, such as `cat .env`.
- The same rule doesn't apply to a script that opens the file.
- A `WebFetch` deny rule for a domain does nothing about `curl` to that domain, unless the sandbox is on.

For an OS-level limit, Raj can run `/sandbox` in a session. The sandbox limits Claude's shell commands on macOS, Linux and WSL2 and picks up `Read` deny rules and `WebFetch(domain:...)` rules, though it isn't a security boundary.